A podcast show-notes generator uses `web_search_20260318` on the Claude Messages API. Its developer wants the simplest flow, a query followed by results, with no code step in between, and would rather stay on this version.

That code step is dynamic filtering, in which Claude runs code to narrow search results; it comes with `web_search_20260209` and later versions. One setting on the `web_search` tool turns it off:

```json
"allowed_callers": ["direct"]
```

The choice also bears on data handling. On `/v1/messages`, the web search tool is eligible for zero data retention (ZDR), with restrictions applying to Covered Models, and for HIPAA readiness. However, `web_search_20260209` and later versions are by default not eligible for Legacy ZDR, EFS ZDR or HIPAA readiness, and the reason is their use of dynamic filtering.